**`notifications/resources/list_changed` (MCP 2026-07-28)**

`ResourceListChangedNotification` is the schema type for the method `notifications/resources/list_changed` in the Model Context Protocol (MCP) 2026-07-28 specification. A server uses this optional notification to tell a client that the list of resources it can read from has changed. Delivery has two conditions: the message goes out only on a `subscriptions/listen` stream, and the client must have requested it via the `resourcesListChanged` filter field.

```json
{
  "jsonrpc": "2.0",
  "method": "notifications/resources/list_changed",
  "params": {
    "_meta": {
      "io.modelcontextprotocol/subscriptionId": "listen-1"
    }
  }
}
```